After moving a podcast show-notes agent to async tools, a developer sees that episode links returned by the team's own catalog tool do not open right away.

In a Claude Managed Agents (beta) session with async tools, Claude calls custom tools, the ones your application runs, from scripts instead of directly. `web_fetch` opens only URLs that have appeared through an accepted source, and a URL in such a result needs two steps first. Claude reads that the script has ended. Then Claude writes the whole URL in a message or a later script. After that the URL can count, unless the result is marked `is_error: true`.

This holds even when the tool merely repeats input that a script built, so a script-assembled URL can become fetchable this way. The developer should keep `allowed_domains` set on `web_fetch`, listing only the sites the agent needs.